The judge model in the end-to-end evaluation of the Claude Cookbook guide "Retrieval augmented generation" (published July 2, 2024) grades on substance, not wording. In the recorded run the judge was Claude 3.5 Sonnet. A Generated Answer (the pipeline's response) may be phrased differently from the Correct Answer (the reference) or may add detail, and it is still marked correct on two conditions: it does not contradict the Correct Answer, and it leaves out no critical information.